One changed field resolves the case where an organization can't satisfy the retention rule (30 days, absent qualification for zero data retention) that Claude Opus 5.6 brings as a Covered Model. In the beta advisor tool, the `model` inside the tool definition selects the advisor that guides the executor. Shown with only its type and model, the revised Messages API definition is:

```json
{"type": "advisor_20260301", "model": "claude-opus-5-5"}
```

Every executor that `claude-opus-5-6` could advise also accepts the new value. It identifies Claude Opus 5.5, which is outside the Covered Models.